**A 64-bit PC reported as 32-bit during Claude Code install**

Your computer can run 64-bit Windows and still have the Claude Code installer reject it. The cause in that case is the PowerShell window you opened: `Windows PowerShell (x86)`, one of two Start menu entries alongside plain `Windows PowerShell`, starts a 32-bit process. Claude Code needs a 64-bit operating system, and an install launched from the x86 window produces the same error as a real 32-bit edition would: "Claude Code does not support 32-bit Windows".